`otlpContentCapture` and `otlpEndpoint` are the two Claude Desktop on third-party (3P) keys to inspect when the content capture check, a search of stored OpenTelemetry logs for a test prompt, fails. `otlpContentCapture` lists the content categories: check it when the line for a category that you set is missing, then restart Claude Desktop and run the check again. `otlpEndpoint` holds the collector's address: check it, together with the collector's own log, when the stored files gained no records.